`MyBrowser` below stands for your Python driver class in Anthropic's beta browser toolset, and it must implement both gated members, `javascript_exec` and `file_upload`:

```python
browser = MyBrowser(
    backend,
    configs={"javascript_exec": {"enabled": True}, "file_upload": {"enabled": True}},
    confirm=make_confirm(),
    url_policy=url_policy,
)
```

`configs` enables the two members. `make_confirm()` is your factory for the required approval callable, and `url_policy` is your check on `navigate` URLs. Uploads need a `file_policy` argument on top of this. Enable `javascript_exec` only when egress rules hold the browser's outbound connections to the hosts the task needs.